**`notifications/subscriptions/acknowledged` in MCP**

`notifications/subscriptions/acknowledged` is the message with which a Model Context Protocol (MCP) server, in protocol version 2026-07-28, acknowledges a client's `subscriptions/listen` request, the request that opens a notification stream. It is the first message that carries the subscription's ID in `_meta`. The server sends no other notification for that subscription before it.

```json
{
  "jsonrpc": "2.0",
  "method": "notifications/subscriptions/acknowledged",
  "params": {
    "_meta": {
      "io.modelcontextprotocol/subscriptionId": 4
    },
    "notifications": {
      "toolsListChanged": true
    }
  }
}
```